Fixing a Sonnet-only allowlist after the Sonnet 4.5 retirement

A coding bootcamp lets students use only Sonnet in Claude Code. Its administrator, Fatima, restricted the choices with an approved list containing the short name `sonnet` and no Opus model. The classroom machines run a version older than v2.1.332 on Google Cloud's Agent Platform, and students' requests fail.

That list is the `availableModels` allowlist. Before Claude Code v2.1.332, on Agent Platform or Microsoft Foundry, the `sonnet` alias resolves to Sonnet 4.5, which has retired there, so requests to it fail. When an enforced `availableModels` list has `sonnet` and no Opus, the administrator puts the newer model's ID in the list in place of `sonnet`.

Fatima replaces `sonnet` with `claude-sonnet-5`. This accompanies the other fix for those versions: setting `ANTHROPIC_DEFAULT_SONNET_MODEL` to the newer model (its deployment name on Microsoft Foundry) and setting `ANTHROPIC_DEFAULT_OPUS_MODEL` too.